A member who has had Claude Desktop open since before an administrator finished setup may not see Microsoft 365 access yet. Starting the app again or signing in to Claude for Government brings it in, since either event delivers the saved configuration. The setting being delivered is the **Microsoft 365** card on the Config page, and it must have been saved first for the Microsoft 365 connector to arrive.